Because the Anthropic git proxy's URL is per-session while linked worktrees share origin, a runner in a Claude Code self-hosted environment can't combine the proxy with a capacity higher than one. Trying it ends in a failed start, with a log line containing `[runner:fatal] --use-anthropic-git-proxy requires --capacity 1`. There are two fixes: set `--capacity 1` and keep the proxy, or keep the higher capacity and omit `--use-anthropic-git-proxy`. Self-hosted environments run cloud sessions on runners in your network and are a public beta for Team and Enterprise plans.